A product manager at a payments startup has built an assistant that can prepare payments for customers, yet she cannot tell which obstacle to tackle first to make it worth anything. Qonto, where more than 600,000 businesses run their banking and bookkeeping, offers one answer in its Claude case study. Sophie Cornay, Business Unit Manager of Qonto's AI Lab, put trust first: "Users need to trust your agent. Otherwise they don't delegate, and the value is when they start delegating."

In her view an agent, meaning AI software that carries out tasks for the user, pays off only once people hand work over to it. Qonto designed for that trust in specific ways. Any action with a financial or customer relationship impact requires user confirmation, the review screen shows just enough to approve a transfer, and deterministic checks sit alongside the model on the most sensitive use cases.